# By the clock: timing a `files.store` change on self-hosted Claude Managed Agents

This timeline follows a self-hosted Claude Managed Agents stack that runs on one host with Docker Compose. The Files API is in preview on self-hosted servers and remains off until the server has a file store, the place that holds file contents. A bucket can serve as the store, and a server on one host can use a directory, as this one will. The stack has an extra Compose file and a custom project name, and `CMA_SANDBOX_MAX_IDLE` isn't set.

**09:00.** The operator clears the Anthropic variables, lists every Compose file and exports the project name. Had the stack used a `docker-compose.override.yml`, it would be in the list as well.

```bash
unset ANTHROPIC_BASE_URL ANTHROPIC_API_KEY ANTHROPIC_AUTH_TOKEN
export COMPOSE_FILE=docker-compose.yml:docker-compose.egress.yml
export COMPOSE_PROJECT_NAME=<project name>
```

**09:02.** The `files.store` setting is saved in `compose.config.yaml`, and the clients are stopped.

**09:03.** A check from a separate terminal finds one session still `running`. The wait can't begin yet.

**09:06.** No session is `running`, so the wait starts. It lasts 2 minutes because `CMA_SANDBOX_MAX_IDLE` is unset. With the variable set, it would last 1 minute longer than that value. During this time, idle sandboxes save their memory store files.

**09:08.** In the Compose terminal, the operator restarts the services:

```bash
docker compose stop sandbox
docker compose up -d --force-recreate cma-server sandbox
```

The server and sandbox log checks follow, and clients return after both pass. The stop, wait, restart and checks are repeated for every later change to `files.store`.